**If I turn on memory and write really detailed custom instructions, the new Claude model will be basically identical to the retired one, right?**

That expects more than these tools can deliver. Anthropic is direct that its strategies for adapting to model transitions aren't perfect. Enabling memory, letting Claude search past chats, and using projects with custom instructions and context can help a new model adapt to your preferences and communication style. They can only go so far, however, toward preserving or replicating the unique experience of interacting with a particular model. Anthropic recognizes that this experience is intrinsically important to many users. Treat the strategies as ways to smooth the transition to a newer Claude model, without counting on an exact copy of the retired one.